**Our Python MCP server lives in our repo. How do I set it up so everyone on the team gets it in Claude Code after cloning?**

Add it at project scope, from the repository's root folder:

```bash
claude mcp add --scope project rooms -- \
  uvx --from "mcp[cli]==2.4.0" mcp run path/to/server.py
```

This records the server in `.mcp.json` in that root folder. Commit the file, and every clone will include it. Notice that `path/to/server.py` has no leading slash. A relative path keeps the command valid no matter where a teammate cloned the repository. The server isn't hosted centrally: each time a teammate starts a session in the repository, Claude Code runs the start command on that person's own computer.